**Anatomy of a skill, per skill-creator**

The skill-creator skill in Anthropic's financial-services repository says that every skill consists of a required SKILL.md file and optional bundled resources. The resources are `scripts/` for executable code, `references/` for documentation loaded into context as needed, and `assets/` for files used in output.

```
skill-name/
├── SKILL.md (required)
│   ├── YAML frontmatter metadata (required)
│   │   ├── name: (required)
│   │   └── description: (required)
│   └── Markdown instructions (required)
└── Bundled Resources (optional)
    ├── scripts/          - Executable code (Python/Bash/etc.)
    ├── references/       - Documentation intended to be loaded into context as needed
    └── assets/           - Files used in output (templates, icons, fonts, etc.)
```